**Why the Code tab's file pane has no Save button**

Edits you type into the file pane of Claude Desktop's Code tab are written automatically, which explains the missing **Save** button. A warning can appear if the file changed on disk, and it lets you either overwrite that version with your edits or throw your edits away. For manual control, with **Save** to write changes and **Cancel** to revert them, open the pane's **⋯** menu and uncheck the setting named **Auto save**.